**I was told only Owners can add connectors. We're on Enterprise and I have a custom role. Am I stuck waiting on an Owner to add Microsoft 365?**

Not necessarily. On Claude Enterprise plans, the Microsoft 365 connector can be added by an Owner, a Primary Owner, or a member whose custom role has **Libraries** set to **Can manage**. With that setting, you can both add the connector for the organization and limit its tools, the same two things an Owner does during setup. Check your role's **Libraries** setting. This option is specific to Enterprise; on Team plans the job falls to an Owner or Primary Owner. Either way, a Microsoft Entra Global Administrator still has to approve the connector for your tenant before members can connect.